**Our CFO wants some what-if runs, but I'm nervous about anything altering the official plan. Can I test assumptions in Cube through Claude without that happening?**

Yes. The Cube MCP server, offered through the Cube Software listing in the Claude marketplace, supports scenario modeling built around copies. The listing puts it this way: "duplicate a scenario and test assumptions without touching the plan of record." The plan of record is the official plan your team works from. You have Claude duplicate a scenario, then try out your assumptions on the duplicate, leaving the plan of record as it was. The server's tools include `duplicate_scenario`. Scenario is also one of the dimensions in a Cube model that Claude can explore.